**Q: My agent is paused until someone confirms a tool call. I looked for a "waiting for approval" status and can't find one. What will the session report?**

It reports `idle`. Claude Managed Agents (beta) uses that status whenever the agent is waiting for input, and input includes tool confirmations as well as user messages. None of the four statuses (`idle`, `running`, `rescheduling`, `terminated`) is specific to approvals.

You'll also see `idle` at the very start if you create a session without `initial_events`. The status is `running` while the agent is actively executing. Because `idle` covers several situations, including a session whose workflow run is still open, the status alone won't tell you that the work is done.